**Our audit tool's key reads every plugin without trouble. Could I borrow it to check a Git repo before we hook it up as a marketplace?**

Only if it holds a plugin scope as well. In the Claude Enterprise Plugins API, that pre-connection check is called marketplace validation (`POST /v1/organizations/plugin_marketplaces/validate_repository`, or `validate_archive` under the same path). A marketplace is a container of plugins. Validation is granted by `read:plugins` and by `write:plugins`, and either one is enough.

A key whose only scopes are `read:org_audit` or `read:compliance_org_data` cannot validate a marketplace, and it cannot perform any write either. If checking the repository is all you need to add, use a key with `read:plugins`, which permits validation while leaving uploads, deletions and setting changes out of reach.